A platform engineer named Tomasz has been asked to build one internal Go service that looks after every add-on his company keeps in its Anthropic organization. Before sketching the design, he needs to know where those operations live.

In the Anthropic Go SDK (anthropic-sdk-go), organization plugins are managed through the beta service `client.Beta.Organization.Plugins`. Five methods act on the plugins themselves: `New`, `Get`, `Update`, `List` and `Delete`. Three sub-resources hang off the same service:

- `Plugins.Versions` creates, reads, lists and downloads versions of a plugin.
- `Plugins.InstallationSettings` updates, lists and removes installation settings.
- `Plugins.Shares` lists a plugin's shares.

Every one of these calls uses a path under /v1/organizations/plugins, so Tomasz can group them in one package. His design notes should also record that the service is in beta, which is why each call starts with `client.Beta`.